**Q: Which MCP servers are known to work with OAuth in Claude Code plugins?**

Three kinds appear in the list of known OAuth-enabled MCP (Model Context Protocol) servers in the plugin-dev toolkit's mcp-integration authentication reference, from the anthropics/claude-plugins-official repository: GitHub, Google services and custom OAuth servers. GitHub and Google services each carry the qualifier "when available", so the list doesn't promise that either is available at a given time. The entry for custom OAuth servers has no such qualifier. Claude Code runs the OAuth 2.0 flow automatically for SSE and HTTP servers.